The `onboarding` skill in the Claude for Manufacturing plugin reports connector options but never connects. For systems outside its four supported connectors, it gives no setup steps, attempts no connection and takes no credential, since connector auth is always owner-initiated. The plant chooses, and the `custom-connector` skill does the work. Step 12, where the options are reported, is deferrable: saying "later" ends it, and each system stays on the gaps list as "connector options not reviewed".